# Deciding how a Python MCP tool should finish

A tool written with the Python SDK for the Model Context Protocol (MCP), version 2.4.0 or higher, can end by raising an error or by returning a result. The `get_alerts` tool from the MCP weather server tutorial, which looks up National Weather Service alerts for a US state, shows how to choose.

**Did the work fail?** Raise `ToolError` with a message. The alerts tool does this in two cases: the weather request produced no data, or the data lacks a `"features"` key.

```python
from mcp.server.mcpserver.exceptions import ToolError

if not data or "features" not in data:
    raise ToolError(f"Unable to fetch alerts for {state_code}.")
```

**Did it succeed and find nothing?** Return an ordinary result. For `get_alerts`, zero alerts is an empty list and no error is raised. The caller gets a regular `CallToolResult` whose `alerts` list is empty and whose text reads `No active alerts for {state_code}.`, with the state code filled in.

**Is JSON acceptable as the readable text?** Return the Pydantic model by itself. The text that goes out is then that model's JSON.

**Should the text be written by hand?** Return a `CallToolResult`, the result object from `mcp.types`. It carries your own wording alongside the structured content:

```python
return CallToolResult(
    content=[TextContent(type="text", text=text)],
    structured_content=alerts.model_dump(mode="json"),
)
```

In this code `text` is the string you formatted, and `alerts` is an instance of the Pydantic model `Alerts`.

| Situation | Ending |
|---|---|
| Request failed or response unusable | `raise ToolError(...)` |
| Nothing found | `CallToolResult` with an empty list |
| JSON is fine as text | Return the Pydantic model |
| Custom text wanted | Return `CallToolResult` |